Claude Academy's example on Bayesian reasoning shows Claude Opus 5.5 building three items for a user. The base rate explorer is an interactive simulator for adjusting base rates (how common the thing being looked for is), test accuracy and specificity. The concept map is a one-page visual linking base rate reasoning to related ideas. The downloadable file `signal-audit-workbook.xlsx`, built from the user's hiring data, has three tabs: the pipeline with base rates at each stage, a signal audit showing which interview criteria predict success, and a decision framework for evaluating any screening criterion.